**Q: Upgrading from Claude Haiku 4.5 to Haiku 5.5. Can I just swap one row of prompt caching prices for another in my config?**

You'll need two rows for the new model. Claude Haiku 4.5 has a single set of prices per million tokens: $1 base input, $1.25 for 5-minute cache writes, $2 for 1-hour writes, $0.10 for cache hits and $5 output. Claude Haiku 5.5 is priced by prompt length, with the boundary at 100,000 tokens:

| Haiku 5.5 prompt length | 5m write | 1h write | Cache hit |
| --- | --- | --- | --- |
| Up to 100,000 tokens | $0.125 | $0.20 | $0.01 |
| Over 100,000 tokens | $0.625 | $1 | $0.05 |

Cache reads and cache writes count toward a request's prompt length.